Tomasz maintains a small in-house client library for a team of survey analysts. They want a later request to Claude to pick up the same working environment that an earlier request used, and he has to decide what type the new argument accepts.

The Claude Messages API covers this with `MessageCreateParamsContainer`, a container identifier for reuse across requests. It is defined as a union of two forms:

```
MessageCreateParamsContainer = ContainerParams or string
```

A caller can therefore supply either a `ContainerParams` object or a plain string. Tomasz types his argument to accept both forms, because a signature limited to strings would shut out analysts who pass the object, and one limited to `ContainerParams` would shut out those who pass a string.